**Question:** We run one compaction pipeline across several Claude models. Is there a server-side switch for discarding outdated thinking blocks in the turns we keep, and does it behave identically everywhere?

**Answer:** The switch exists, with a model-specific condition. After threshold compaction (beta) replaces history with a summary, thinking blocks in reinserted turns fail the prefix check on models with preserved thinking. To have the API drop them, set `prefix_mismatch_behavior` to `"drop_block"` in your thinking block binding settings and send the `thinking-binding-controls-2026-08-01` beta header.

On Claude Sonnet 5.5 and Claude Haiku 5.5, the option works only with `thinking: {"type": "adaptive"}`. If your pipeline uses any other thinking setting on those two models, remove the `thinking` and `redacted_thinking` blocks in your own code before sending the request.